The platform engineer at a furniture retailer runs the MCP tunnel that links Claude Enterprise to an inventory service. He notices one of the tunnel's tokens in a build log that many colleagues can read. He has full access to the cluster, and he wonders whether he can handle the cleanup alone.

The leak response for an MCP tunnel in Claude Enterprise is split between two people. An Owner, meaning someone with the Owner or Primary Owner role, starts immediately on the tunnel's page. That page opens from **Organization settings > Tunnels** in claude.ai, at `https://claude.ai/admin-settings/tunnels`. The engineer who runs the tunnel stack does every step that doesn't name the Owner.

His first move is therefore to reach an Owner, who revokes the token. He then handles his own parts, such as listing the certificate authorities that the installs use.